Five skills in the Claude for Manufacturing plugin consume a document template supplied by the plant. `ncr-writeup` uses the plant's NCR form for nonconformances, `root-cause-capa` uses its 8D format, and `quote-build` uses its quote layout. `supplier-quote-request` takes the supplier RFQ package, while `trade-study-report` takes the trade study memo. These documents vary by plant and frequently by customer program, and Claude collects them during setup as group 9 of the `onboarding` skill's interview.